**Which MCP package goes with C#, Java, PHP, Ruby or Rust?**

*Our teams use a bit of everything, and we want to expose internal MCP servers as custom tools for Claude Managed Agents.*

Each language has an MCP (Model Context Protocol) SDK to add beside the Anthropic SDK for this beta feature:

- **C#:** `dotnet add package ModelContextProtocol`
- **Java:** the dependency `com.anthropic:anthropic-java-mcp`
- **PHP:** `composer require mcp/sdk`
- **Ruby:** `bundle add mcp faraday event_stream_parser`
- **Rust:** `cargo add rmcp --features client,transport-streamable-http-client-reqwest`

One limit affects these five languages. `EnvironmentWorker`, the prebuilt SDK worker that serves tools from a self-hosted sandbox, exists only in the Python, TypeScript, and Go SDKs.